Noor has two jobs for Claude this week. One is a toast for her brother's wedding. The other is the property listing she writes for every new rental, for which she uploads the same template and restates the same rules each time.

The toast calls for regular prompting: she explains what she wants, provides context about the couple and refines the output. Prompting of this kind suits one-off tasks and exploratory work.

The listing is a case for Skills, Claude's way of packaging an approach to a recurring task. A skill is active everywhere she works with Claude, so she stops re-uploading the template and re-explaining her standards. Noor can describe the listing task to Claude and have it build the skill file. On Free, Pro, Max and Ultra plans she first checks that Code execution and file creation is enabled in Settings > Capabilities.